# Direct provider connections and an experimental scripting mode

A Claude Desktop on third-party (3P) deployment that connects directly to Microsoft Foundry, Google Cloud's Agent Platform, Amazon Bedrock, or Amazon Bedrock Mantle, and that isn't managed from the Enterprise Admin Console, lets users turn on an experimental Claude Code feature unless administrator settings keep it off. In it, Claude writes scripts that call its tools. After a user enables it, it can apply to Code sessions on the device itself and to sessions on SSH hosts running Linux or macOS. The feature is Code Mode.